Where does an AWS session token go when PHP code calls Claude through Amazon Bedrock's `bedrock-runtime` endpoint? The Anthropic PHP SDK takes it as `securityToken`, next to the access key ID, secret access key and region, in `Bedrock\Client::withCredentials`. The reply text is then available at `$message->content[0]->text`.

```php
<?php

use Anthropic\Bedrock;

$client = Bedrock\Client::withCredentials(
    accessKeyId: getenv('AWS_ACCESS_KEY_ID'),
    secretAccessKey: getenv('AWS_SECRET_ACCESS_KEY'),
    region: 'us-west-2',
    securityToken: getenv('AWS_SESSION_TOKEN'),
);

$message = $client->messages->create(
    maxTokens: 256,
    messages: [['role' => 'user', 'content' => 'Hello, world']],
    model: 'global.anthropic.claude-opus-4-6-v1',
);
echo $message->content[0]->text;
```

For this Claude Opus 4.6 model, or any model numbered 4.6 or lower, don't let an install upgrade the SDK: the newest release defaults to API version `2026-10-21`, which those models can reject with a 400 error on Bedrock.